Listing a session's event history in the Claude Managed Agents beta will never turn up preview events, because the server does not persist them. These previews, called event deltas, exist only on streams, and a stream connection has to ask for them. Session-level and per-thread connections both opt in through `event_deltas`, written `--event-delta` in the CLI, `event_deltas[]` in curl, `EventDeltas` in C# and Go, and `eventDeltas` in Java and PHP.